One line of configuration is holding up a developer at a subtitle-editing product: the host address. Her poller, which gathers the cases Anthropic sends for investigation, has `https://api.anthropic.com` hard-coded, and she now has to ship it for three deployments.

For the Safety Cases API, a beta part of the Compliance API, the base URL depends on the platform:

- **Claude API credentials** go to `https://api.anthropic.com`.
- **Claude Platform on AWS** accepts any region's base URL, because each one returns the Safety Cases of every region. One region in her configuration is enough.
- **Claude Models on Google Cloud (Anthropic managed)** uses the base URL without the workspace. Append the API's path to it, such as `/v1/compliance/review/cases`.

Credentials change along with the address: AWS credentials on AWS and Google Cloud credentials on Google Cloud. All three need the `anthropic-version` header on every request.